After renaming several functions on her accounting server, Fatima sees clients still asking for the old names. Her handler answers these the same way it answers a failed calculation, with a normal result flagged as an error.

The Model Context Protocol (MCP), version 2026-07-28, separates the two cases for `tools/call`, the method that invokes a server's tool. Errors in finding the tool should be reported as an MCP error response, not as a `CallToolResult` with `isError: true`. The same applies to an error indicating that the server does not support tool calls, and to any other exceptional condition.

An error response is a `JSONRPCErrorResponse`, which carries `jsonrpc: "2.0"`, an optional `id` and an `error` field instead of `result`. Fatima should send that for unknown tool names. Failures that originate from a tool, such as the failed calculation, SHOULD stay inside the result with `isError` set to true.